# Troubleshooting: `workflow_run.error` in a Managed Agents session

A workflow run in the Claude Managed Agents beta API is background work that the session's agent starts, driven by a plan (a program the agent wrote). The `workflow_run.error` event appears when a run meets an error or when an error prevents a run from being created.

**Symptom: `workflow_run_id` is `null` on the event.**
No run was created, so there is no identifier to report. Check `error.type`. The value `max_workflow_runs_error` means the session was already at its limit of open workflow runs, that is, runs that have not ended. This type appears only on `workflow_run.error` events, so searching `workflow_run.status_ended` events for it finds nothing.

**Symptom: the same failure is logged twice.**
This is expected. When a run ends with `result.type` set to `error`, it first emits `workflow_run.error` and then `workflow_run.status_ended`, and both carry the same `error`. Count such a failure once per `workflow_run_id`.

**Symptom: a run failed and the cause is unclear.**
Each error has a `type` and a `message`. Read the type first:

- `timeout_error`: the run hit its time limit.
- `program_error`: the plan failed, or the server refused it.
- `thread_limit_error`: the run went over the number of threads that a run is allowed to create.
- `unknown_error`: the failure has no type of its own.

**Symptom: a timeout message says nothing about what the agent was doing.**
The `message` of a `timeout_error` is a short explanation written by the server, and it never includes content from the run or its agents.